**Was the customer charged for that failed call?**

No, provided that the failure came from an unconfirmed billing check. In the linked billing beta on Claude Platform, the Claude API declines to serve a request when it can't confirm that the customer can be billed, and it doesn't bill the request. A similar failure can reach requests that bill no customer at all, when your own organization's billing settings can't be read. Both situations surface as HTTP 503 with `overloaded_error`, which you retry with backoff.